**The RevenueCat Plugin for Claude Code: An Overview**

RevenueCat is an in-app purchase backend, and the RevenueCat plugin lets developers manage that backend directly from Claude Code. The plugin is listed in the Claude marketplace at claude.com/marketplace/plugins/revenuecat, where it is summarized as "Set up RevenueCat, integrate it, and access data." Three platforms are supported: iOS, Android, and Web.

The link between Claude Code and RevenueCat runs through the RevenueCat MCP server, and the plugin connects to that server via OAuth. According to the marketplace listing, this connection gives a developer full control over six kinds of RevenueCat object without leaving the development workflow: projects, apps, products, entitlements, offerings, and webhooks.

Two sets of tools are included. The first is four slash commands, which are typed with a leading slash and share the `rc:` prefix:

- `/rc:status`
- `/rc:create-app`
- `/rc:create-product`
- `/rc:apikey`

The second is three specialized agents, intended for more involved tasks. They are named Project Bootstrap, Troubleshooting, and Paywall Builder.

Paywall Builder shows how the agents' work differs from managing backend records. It creates styled paywalls, and those paywalls are integrated with the app's design system. Among the seven tools, it is the one whose description concerns styling and design, whereas the slash commands deal with the project overview, apps, products, and SDK keys.